Node.js is a prerequisite of the `/claude-for-msft-365-install:setup` wizard for the Claude Office add-in, since Steps 4 and 6 shell out to `node` and `npx`. The wizard has Claude check with `node --version`. If Node is missing, Claude must ask the admin before installing it, because the machine is theirs. With a yes, Claude uses the admin's package manager, as in these examples; with a no, setup stops there.

```bash
brew install node              # mac
winget install OpenJS.NodeJS   # win
```